**What stops compiling in TypeScript messages after `@anthropic-ai/sdk` 1.0.0**

Most Claude API message code survives the TypeScript SDK v1 upgrade, because a literal naming its role still passes:

```typescript
{ role: "user", content: "Hello, Claude" }
```

An image block in a system message does not. That role's type in the `MessageParam` union accepts a string or text blocks, with `tool_addition` and `tool_removal` blocks added in `beta`. Beta code may also meet `undefined` in `BetaMessageParam` content, since `BetaSystemMessageParam` makes `content` optional; it is also the sole holder of `clear_at` and `output_config`. All of these are changes to types only.